**How consistently written skills load reliably**

Reliable loading of a Claude Code skill is the stated reason for giving it strong trigger phrases. That convention sits alongside four others: a third-person description such as "This skill should be used when...", imperative/infinitive wording from start to finish, content grounded in official Claude Code documentation, and a security-first approach. These five conventions are the documentation standards that the README of the plugin-dev (Plugin Development Toolkit) plugin lists as shared by every one of its skills.